**Severity and confidence in Claude Security reports**

The Claude Security plugin for Claude Code sends a team of agents to research a codebase for vulnerabilities, has a verification panel vote on each candidate, and delivers a prose report, `CLAUDE-SECURITY-RESULTS.md`. The plugin's report spec, `report-spec.md`, attaches two separate ratings to every finding in that report.

Severity measures exploitability and impact, and the spec says explicitly that it is not a measure of confidence. It has four levels:

- **CRITICAL**: severe impact with nothing in the attacker's way.
- **HIGH**: severe impact behind one real hurdle.
- **MEDIUM**: bounded impact, or serious impact behind several conditions.
- **LOW**: limited impact and demanding exploitation.

Doubt goes into a different field, `confidence`, which holds one word: `low`, `medium` or `high`. The panel's vote clamps it. Only a unanimous panel earns `high`, the workflow has already lowered any other `high`, and `render_report.py`, the script that generates the report's machine-readable companions, lowers it if the report writer raises it.

The severity recorded in `findings.json` is final. When the panel's confirming voters rated a finding below the level its researchers gave it, the workflow lowered it before the report stage, and `coverage.severityLowered` names the finding with both ratings. The writer mentions the change in that finding's **Verification.** line and does not put the researchers' original rating back.

The two ratings together set the order of the report: findings run by severity first and by confidence second. A HIGH finding with `medium` confidence therefore comes before a MEDIUM finding with `high` confidence. The spec's reason is that the reader stops partway down, so what matters belongs at the top.